To learn whether it may spend part of its Anthropic commitment on a partner's product, an organization either talks to its Anthropic account team or selects the "Request to buy" option. The check is needed because purchases of this kind are limited to eligible organizations. This way of buying, through Claude Marketplace, is currently in limited preview.